Once a month, an operations analyst named Diego compiles a table showing when each skill was first added and when it last changed. He would like Terraform to supply those dates.

In the Anthropic Terraform provider (public beta), the `anthropic_skills` data source returns skills in a list called `items`. Every entry has six read-only attributes: `created_at`, `display_name`, `id`, `latest_version_id`, `source` and `updated_at`. Two of them answer Diego's question. `created_at` records when the skill was created, and `updated_at` records when it was last updated. Both are strings that hold ISO 8601 timestamps.

```hcl
data "anthropic_skills" "all" {}

output "skill_dates" {
  value = {
    for s in data.anthropic_skills.all.items :
    s.id => { created = s.created_at, updated = s.updated_at }
  }
}
```

Since the attributes are read-only, Diego can report these values but cannot set them through the data source.